**Code review: a Python helper that sends documents to Claude**

The helper under review uses the Anthropic Python SDK with `claude-opus-5-6` on the Claude API:

```python
import anthropic

def ask(url, question):
    client = anthropic.Anthropic()
    message = client.messages.create(
        model="claude-opus-5-6",
        max_tokens=1024,
        messages=[
            {
                "role": "user",
                "content": [
                    {"type": "document", "source": {"type": "url", "url": url}},
                    {"type": "text", "text": question},
                ],
            }
        ],
    )
    return message.content
```

**Request shape: correct.** A user message holds a `document` content block with a `url` source, and the question follows in a text block.

**Return value: incomplete.** Claude's analysis arrives as text blocks in `content`, which the helper returns. The response also carries `usage`, with `input_tokens` and `output_tokens`. Returning the whole message would let callers see how many tokens a PDF consumed.

**File types: unchecked.** Nothing stops a caller from passing a link to a .docx or .xlsx file. Document blocks do not support these binary formats, which have to be turned into text or PDF first. Plain text such as .txt, .csv, or .md follows another route: upload it to the Files API as `text/plain` and reference its `file_id`.

**Portability: limited.** The URL source has no noted restriction on the Claude API, Claude Platform on AWS, or Claude Models on Google Cloud (Anthropic managed). Amazon Bedrock, including bedrock-runtime, and Claude Models on Google Cloud (Google managed) accept only base64 sources, so the helper needs a base64 path before it runs on those platforms.